Ten minutes is 600 seconds, and that number is the only value you pick when telling Claude how long one pause for a slow tool result may last:

```json
{ "type": "wait_20261101", "name": "wait", "max_wait_seconds": 600 }
```

This object is the `tools` entry for the wait tool, part of async tools on the Claude Messages API for Claude Opus 4.8 and newer models. The type is fixed as `wait_20261101` and the name as `wait`. You may omit `max_wait_seconds` entirely. If you keep it, your own code applies the limit.